`workflow_run.error` is a Claude Managed Agents (beta) event with two uses: it reports an error in a dynamic workflow run, or it reports that the server refused to start one. The payload has `workflow_run_id`, which is `null` when no run was created, and an `error` object holding `type` and `message`. Those are the same fields found in `result.error` on `workflow_run.status_ended`, the run's last status event.